A furniture retailer upgrades three Claude services on the same afternoon, and each still configures both an API key and an authentication token. The on-call engineer sees three different symptoms and suspects three separate bugs.

All three share one cause. SDK clients for Claude API version `2026-10-21` hold one credential, and each language reports a second one at a different moment:

- **C# SDK v13:** setting the second credential throws an `ArgumentException`.
- **Java SDK v3:** `build()` throws an `IllegalStateException` that names the two.
- **Go SDK v2:** `anthropic.NewClient` returns no error, so every request the client makes fails with it.

The Go service can therefore get past client construction and fail only when it calls Claude. In each service, the fix is to remove one credential, as in this Java client:

```java
AnthropicClient client = AnthropicOkHttpClient.builder()
    .apiKey(apiKey)
    .build();
```